**Q: What's the term for the stuff passed back and forth during a Claude Managed Agents run? Is a tool result a different mechanism from a user message?**

The term is **events**. In Claude Managed Agents (beta), events are the messages exchanged between your application and the agent, and a tool result and a user message both belong to that category. User turns, tool results and status updates are all events, so they fall under one concept. Events are one of four core concepts, alongside the agent (model, system prompt, tools, MCP servers and skills), the environment (configuration for where sessions run) and the session (a running agent instance within an environment).